**Troubleshooting: finding a lesson in the Claude Academy Vertex AI course**

These entries apply to the course "Claude with Google Cloud's Vertex AI" on Claude Academy.

**"I can't find the Vertex AI setup lesson."** It is the second lesson of "Accessing Claude with the API", between accessing the API and making a request. That same section holds multi-turn conversations, system prompts, temperature, response streaming and controlling model output.

**"There seem to be two lessons on structured data."** There are two. "Structured data" closes the lessons of "Accessing Claude with the API", while "Tools for structured data" is in "Tool use with Claude". Multi-turn conversations also appear in both places, the second time as multi-turn conversations with tools.

**"Web search isn't under Features of Claude."** The web search tool is the last lesson of "Tool use with Claude", which also covers tool functions, tool schemas, message blocks, sending tool results, multiple tools, the batch tool and the text edit tool. Quiz 4 of 9, which takes 5 minutes, follows it. "Features of Claude" teaches extended thinking, image support, citations, prompt caching and the rules of prompt caching.

**"I'm looking for embeddings or BM25."** Text embeddings and BM25 lexical search are both in "Retrieval Augmented Generation" (RAG), which starts right after the tool use quiz. Its other lessons are on text chunking strategies, the full RAG flow, implementing that flow, a multi-index RAG pipeline, reranking results and contextual retrieval.